# Porting a Claude Tag script to Terraform

Scripts that call the Claude Tag API directly can't be translated line by line into resources of the Anthropic Terraform provider. The API is in beta and open only to Claude Enterprise organizations.

## What carries over

The setting values, rate limits and error codes of the Claude Tag API apply to Terraform runs too. The beta header needs no handling, because the provider adds `experimental-claude-tag-2026-10-21` on your behalf.

## What must be rewritten

**Partial updates.** A script can send one setting and leave the rest untouched. In Terraform, `settings` is required on channel and workspace resources, and five settings are cleared when absent: `enabled`, `instructions`, `model`, `environment_id` and `guest_policy`.

```hcl
resource "anthropic_beta_claude_tag_slack_workspace" "main" {
  id = "slws_..."
  settings = {
    enabled = false
  }
}
```

Applying this resource clears the other four. The workspace inherits them from then on, and the values it had stored are gone for good. With `settings = {}`, all five would be cleared.

A channel's reply mode is outside this rule: omitting `reply_mode` leaves its value as it was.

**Object settings.** A setting that is an object in the API, such as `guest_policy`, has another form in Terraform. Look it up among the arguments and attributes that the Terraform Registry lists for the `anthropics/anthropic` provider instead of copying the request body.

## Handing over

The channels that the script configured are already set up, so the first apply of each `anthropic_beta_claude_tag_slack_channel` resource clears its omitted settings. A workspace resource's first apply does this in every case. Terraform's plan warns about the clearing without showing what is stored. Import each channel and workspace beforehand to see the values and keep them.